Someone inspecting a federation rule, the Claude API's binding between an external OIDC identity and Anthropic, can read many of its settings from one response. `id`, `name` and `description` appear there, along with `issuer_id` and `issuer_name`. So do `oauth_scope`, `token_lifetime_seconds` and `attributes`. Three fields concern workspaces: `applies_to_all_workspaces`, `workspace_ids` and the legacy `workspace_id`. All eleven are part of the example response for the beta Get Federation Rule endpoint, `GET /v1/organizations/federation_rules/{federation_rule_id}`.